**Q: We plan to clear some attestations and also switch Security posture off. Does the order matter?**

Yes: clear them first. While Security posture is turned off, nobody can see or clear attestations or comments on the Security posture page in claude.ai. Switching it off doesn't remove them either, since Anthropic keeps both the fields and the comment (the written answer saved with an attestation). The same holds when Security posture is not available to your organization: the data is kept, and the page gives nobody a way to view or clear it. Before clearing, note that an attestation made before comment-blocking data-handling settings applied might have a hidden comment, which clearing deletes. Ask your Anthropic account team first if you might need it.